A `cache_control` breakpoint, the marker that ends a cacheable prompt prefix, carries no fee of its own in Claude prompt caching. Its job is to control which sections of a prompt can be cached independently. Three things are billed: cache writes, which cost 25 percent more than base input tokens for the 5-minute TTL (time to live); cache reads, which cost less than base input tokens at a rate that differs by model; and regular input tokens for any content that isn't cached.